Fast status transitions are session state changes in Claude Managed Agents (beta) that can occur before a late-opened stream connects. A client that sends a message and only then opens the SSE (Server-Sent Events) stream misses them there, along with every other event emitted before the stream opened. The cause is that the stream replays neither current state nor historical events. To read the missed events afterward, list the session's events with `GET /v1/sessions/{id}/events`.